Three values are always needed, and a fourth sometimes, when a company on Claude Platform uses the Admin API to build an Enterprise Frontier Safeguards workspace around a customer's own bucket. The customer is named in `user_profile_id`. Their registered bucket appears twice, in `safeguards_storage` and in `transcripts_storage`. A customer key that the company registered goes in `external_key_id`, and with no registered key that field isn't set. The credential behind the request must be one that is able to attach storage.